**Q: QuickBooks P&L summary shows zero expenses and a 100% margin. Where is Claude supposed to get the real figures?**

From the Profit and Loss report's rows or from its `monthlyBreakdown`. The report-builder skill in Anthropic's small-business plugin tells Claude to take QuickBooks revenue, expenses and net income from one of those two places. It says never to use three fields in the report's summary: `totalExpenses`, `grossProfit` and `grossProfitMargin`. According to the skill's data sources reference, which labels the problem Trap 2, those fields report 0 or 100% even when the real rows underneath show otherwise. The zero expenses and perfect margin match that known behavior, so the figures should be read from the rows or the monthly breakdown.